**Masking prompts in Claude Code telemetry after 2.1.287**

Anyone who strips or masks `prompt` in Claude Code's OpenTelemetry data has a second field to handle from version 2.1.287 onward. To support backends that nest dotted keys, the `user_prompt` event now carries a duplicate of `prompt` under another name. Every place that removes or hides `prompt` should do the same to that duplicate, which is called `prompt_text`.